**Lovable MCP Server: account and workspace tools**

The Lovable MCP Server, the Lovable connector in the Claude marketplace, lets users create, iterate on, inspect, and deploy Lovable projects through a set of named tools. Its account and workspace tools open the marketplace tool list, in this order:

- `get_me`
- `list_workspaces`
- `get_workspace`

The first is the account tool, while the other two have the workspace in their names.